Local tools in Claude Code cloud sessions is a feature that Anthropic announced in the Claude changelog on November 30, 2026, in an entry carrying the Beta label. The announcement said that cloud sessions of Claude Code can now run commands on the user's own computer. At launch it was offered as a research preview, and the plans named as eligible were Pro, Max, and Ultra.